**`Skipping connection (recent failure cached` after an MCP timeout**

This text begins a message you may meet when retrying an MCP (Model Context Protocol) server from the shell. After Claude Code reports that the server's connection timed out because the computer slept or its clock changed, rerun the `claude -p`, `claude mcp list`, or `claude mcp get` command, keeping the computer awake. If the server then fails with a message starting `Skipping connection (recent failure cached`, wait 15 minutes before running the command once more.